# Worked example: counting turns, subagents, and workflow agents on self-hosted Claude Managed Agents

An operator runs a self-hosted Claude Managed Agents server with `store.backend: postgres` and wants to know how much work can be in progress. Some limits apply per server, and others per session or per run.

**Turns per server.** `scheduler.max_concurrent_turns` is the most turns that a server runs at once on `postgres`. The server adds slots that only subagent turns can use: a quarter of the setting, with a floor of `4`. Workflow agents, which dynamic workflow runs start, get a separate limit equal in size to the setting.

| `scheduler.max_concurrent_turns` | Extra subagent slots | Workflow agent limit |
| --- | --- | --- |
| `128` (default) | 32 | 128 |
| `40` | 10 | 40 |
| `8` | 4 | 8 |

In the last row, a quarter would be 2, so the floor of `4` decides.

**Subagent threads per session.** Suppose a session holds 5 busy and 20 idle subagent threads. That makes 25, the default of `limits.max_live_subagent_threads`, because threads count until they're archived or terminated. The agent can't start another subagent, even when the server has free slots. The setting can be anywhere from `1` to `4000`.

**Workflow agents per session.** The same session has three open workflow runs, each wanting 100 agents. None of them count toward the 25. Each run can have at most 64 at once under the default `workflows.max_live_threads_per_run`, and the others wait. Three times 64 is 192, but `workflows.max_live_threads` holds the session's runs together to 128 by default. On `postgres`, both can be raised as far as `2000`; on `memory`, they stop at `128`.